The `/pre-meeting` skill in Anthropic's Claude for Financial Advisors plugin keeps household identification inside the MoneyGuide pull. According to the skill, the MoneyGuide planning platform stores households surname first and its search matches the start of the name, so the subagent doing the pull searches by surname. If several households match, or the only match is a different household, the subagent returns `IDENTITY MISMATCH` along with what it saw. If nothing matches at all, it returns `NOTHING FOUND` and names the surname it searched.